**Helping Claude tell content types apart and relate them**

Responding to a prompt with several parts involves recognizing what kind of content each part is and how the parts connect. Consider a request for a decision report, where Claude has to see that one stretch of text is sales data and that the numbered steps describe the analysis to perform. Clear delimiters around each type of content make the parsing easier for Claude and strengthen its grasp of the relationships among the parts. XML tags, such as `<sales_records>` placed around the data, supply those delimiters.